Getting output from Claude that fits an existing workflow, instead of output that needs heavy cleanup, is the goal of one lesson Anthropic teaches to Excel and PowerPoint users. The method is to set files up so that three things are understood by Claude from the beginning: the user's templates, slide masters and data structures. This lesson on file preparation is part of the on-demand webinar "Best Practices: Claude for Excel and Claude for PowerPoint."